TAMKO Building Products competes against companies many times its size, Chairman and CEO David Humphreys said, and has stayed competitive because it has used automation and data for 25 or 30 years. He told Anthropic that Claude lets the roofing manufacturer analyze complexity in its manufacturing systems "that would have taken many people years of work, if we could have done it at all."